On Docker Compose, a self-hosted Claude Managed Agents stack stores its PostgreSQL database on the disk that also holds session volumes. Filling that disk can halt PostgreSQL in a matter of minutes and take reads down with it. Inspect usage quickly with a tool such as `df -h` on Linux; if room remains, load on the server is a possible cause and a retry is the right move. The symptom that should prompt this check is write requests returning `529`.